Olu maintains container images for his team, some of them built for musl-based Linux. To keep images small, he configured the package manager to skip every nonessential dependency. After he adds Claude Code through npm, the install finishes but the `claude` binary is missing.

His configuration is the first thing to check. The `@anthropic-ai/claude-code` package delivers its native binary as a per-platform optional dependency, so the package manager must allow optional dependencies.

He should also confirm that each image targets a supported npm install platform:

- `darwin-arm64` and `darwin-x64`
- `linux-x64` and `linux-arm64`
- `linux-x64-musl` and `linux-arm64-musl`
- `win32-x64` and `win32-arm64`

With optional dependencies allowed, he reruns `npm install -g @anthropic-ai/claude-code@latest` without `sudo`. If the binary is still missing, the Claude Code troubleshooting guidance covers that case.